`billing:attribution` is the scope that lets a Claude Platform OAuth app bill its customers through Linked billing (beta). The app receives it when **Bill and link to organizations** is selected under **What the app can do** during creation in the Claude Console. The creator must also select the **I accept Linked Billing Terms on behalf of** checkbox, accepting the Linked Billing Beta Terms for the organization, and click **Continue**.